**Q: What exactly flips `ant` over to Claude Models on Google Cloud (Anthropic managed)? Is there a mode switch somewhere?**

The settings themselves act as the switch. Supplying the project, the workspace ID or the location selects the platform, and it makes no difference whether the value arrives by variable or by flag. The variables are `ANTHROPIC_GOOGLE_CLOUD_PROJECT`, `ANTHROPIC_GOOGLE_CLOUD_WORKSPACE_ID` and `ANTHROPIC_GOOGLE_CLOUD_LOCATION`; flags include `--google-cloud-project` and `--google-cloud-workspace-id`.

Google's generic `GOOGLE_CLOUD_PROJECT` is the exception: on its own, it won't move `ant` to this platform.

To see the result, run:

```bash
ant auth status
```

The setup is right when `Google Cloud` appears as the active credential. Use `ant` 1.43.0 or later, and remember that Anthropic credentials like `ANTHROPIC_API_KEY` outrank these settings.